Better scores and lower cost arrived together in one comparison on Anthropic's internal defect-search benchmark, where both models ran without subagents. The largest score gain over Claude Fable 5.1 was 6.1 points at `high` effort, with a 21% saving. The largest saving was 37% at `medium`, with 3.8 extra points, and `low` brought 3.6 points with a 32% saving. The model that produced these results was Claude Fable 5.2.